**Delta streaming for Managed Agents in C#: which release added what**

Delta streaming for Managed Agents came to the Anthropic C# SDK in stages. Threads received it on 2026-07-22, alongside model effort and initial session events, in version 12.37.0. Events had received it earlier, on 2026-06-30, in a release that also covered agent and deployment webhook events, scoping of vault credential injection, reverse pagination and agent overrides. That earlier release was version 12.34.0.